# Missing includes in the Zoom Windows SDK headers

A C++ header that uses a type normally includes the file that defines it. Some Zoom Windows SDK headers do not. The Zoom plugin for Claude, a partner-built plugin in the GitHub repository anthropics/knowledge-work-plugins, carries a Windows Meeting SDK troubleshooting guide titled "Common Build Errors and Solutions". It states that the SDK has several header dependency bugs that cause compilation errors, and it traces three of them to a definition that a header needs but does not bring in.

The first involves `uint32_t`, an integer type defined in the standard header `<cstdint>`. The SDK headers use the type without including `<cstdint>`, so the compiler reports "C2061: syntax error: identifier 'uint32_t'" together with C3646, C2059 and C2238. The guide places these errors at lines 57 and 65 of `rawdata/rawdata_renderer_interface.h` and at line 139 of `meeting_service_components/meeting_participants_ctrl_interface.h`.

The second gap lies between two SDK headers. At line 139, `meeting_participants_ctrl_interface.h` uses the `AudioType` enum, which is defined in `meeting_audio_interface.h`, a file that the participants header does not include. The visible symptoms are "C3646: 'GetAudioJoinType': unknown override specifier" and "C2059: syntax error: ')'".

The third comes from a forward declaration, a line that names a class without defining it. In `rawdata/rawdata_renderer_interface.h`, the class `YUVRawDataI420` appears only in this form:

```cpp
class YUVRawDataI420;  // Forward declaration only!
```

Its full definition is in `zoom_sdk_raw_data_def.h`. The guide lists the resulting messages as "use of undefined type 'YUVRawDataI420'" and "incomplete type is not allowed".